Staying below 600 requests per minute is not the whole story for every transcript job on Claude Platform's Compliance API. That figure is the limit shared across a parent organization, and for local session endpoints it is the only request budget that applies. One group of endpoints, however, has a second budget stacked on the shared one, so an integration pacing its calls has to respect both there. Those are the remote session endpoints.